**What a reconnect must catch up on**

A reconnect to a Claude Managed Agents (beta) session happens after a stream drops or the server ends it. With async tools, the agent keeps working while calls run, so it may have made new tool calls while your client was away. Those calls need answers. A client that skips earlier events on reconnecting has to change so that it finds and answers them.